"It quoted the wrong price for a brake job" is all the bug report says. The developer of a repair-shop estimating agent needs to learn what the agent sent to its parts-lookup tool and what came back, then attach the evidence to the ticket.

The transcript in the Claude Console's session viewer shows this for Claude Managed Agents (beta on the Claude API and Claude Platform on AWS). A Developer or Admin opens the session from `platform.claude.com/sessions` and reads the conversation grouped by model request. It includes thinking, tool calls with their inputs and their results, and message text as it streams.

To narrow a long run, the developer filters the events. The events can also be copied or downloaded as JSON, which gives the ticket an exact record in place of a screenshot.